A developer is building an internal help bot. Each morning he pastes the latest product changes into the prompt by hand, because the model knows nothing about company documents or anything published after its training ended.

Claude Academy's AI Capabilities and Limitations course identifies three product features that address this limitation: web search, retrieval (RAG and MCPs), and tool use. They exist specifically to patch knowledge gaps by giving the model access to information it was never trained on. The gap exists because a generative AI model's knowledge comes entirely from training data and is frozen at its knowledge cutoff.

His daily pasting is a manual way of supplying that missing information. He can list what the bot lacks, such as recent public news and internal documents, and connect web search, retrieval or tools so the model can reach it.